Claude Code answers Devon's prompts, but the site reliability engineer isn't sure whether they pass through the company proxy or use his saved personal account.

He can confirm the LLM gateway connection inside Claude Code. He starts `claude` from the same shell where he exported the gateway variables, so it inherits them, sends a message, and runs `/status`. Two lines on the **Status** tab settle the question:

* `Anthropic base URL` should show the gateway address, which confirms that requests are routed there. If the line is missing, the variable didn't reach the session.
* An `Auth token` or `API key` line naming the variable he set, `ANTHROPIC_AUTH_TOKEN` or `ANTHROPIC_API_KEY`, confirms that the gateway credential is active rather than a saved claude.ai login.